**My Claude for Legal plugin keeps saying "Run setup first." What setup, and how long does it take?**

That message means the plugin's setup interview hasn't been run yet, and it has to come before any other command. The command has the form `/<plugin>:cold-start-interview`. For the privacy plugin it looks like this:

```
/privacy-legal:cold-start-interview
```

Swap in the name of whichever Claude for Legal plugin you installed. Anthropic's QUICKSTART.md for the repository puts the quick start at 2 minutes and the full version at 10-15 minutes. Once setup is done, run the command that gave you the message again.